**Troubleshooting Claude artifacts and the Claude Slides editor**

*An artifact shows an error.* Look near the error message for the "Try fixing with Claude" button. Clicking it copies the error details into a new message, which you then send so that Claude can diagnose the issue and suggest a fix. The fix may not succeed, and some errors take more troubleshooting.

*F6 does nothing in Claude Slides.* The key normally moves to the editor's next area (toolbar, slide, formatting toolbar, thumbnails, properties panel), and Shift+F6 to the previous one. It is paused whenever a menu, pop-up, or dialog is open and while you're presenting. Cmd+F6 on Mac or Ctrl+F6 on Windows is an equivalent key.

*The arrow keys move an object when you wanted another slide.* The Left and Right arrows change slides only with nothing selected on the slide. Press Escape first. Then the Left arrow or Page Up shows the previous slide, the Right arrow or Page Down shows the next, and a screen reader announces the new slide's number and title.

*The arrow keys won't move a selected object.* Only free-standing objects respond to the arrows (hold Shift for smaller steps), and only they can be brought to front with ] or sent to back with [. An object that stays put belongs to the slide's layout, which positions it for you. Ask Claude to move it.

*VoiceOver is silent in a slide's text box.* In Chrome versions 150 to 152, and in Claude Desktop, VoiceOver doesn't read text as you type it or move through it. Use Chrome 153 or later.